# Code Review: A Claude Code Plugin Manifest

A teammate opened a change that packages the team's `.claude` setup as a Claude Code plugin, a versioned unit that others install in one step. The change adds this manifest at `.claude-plugin/plugin.json`:

```json
{
  "name": "svg-splitter-review",
  "description": "Reviews the SVG Splitter repo",
  "author": {
    "name": "Lewis Menelaws"
  }
}
```

**Comment 1, on validity.** This passes as written. The manifest holds a plugin's name, version, description and author, and `name` is the only field it requires. The file as a whole is optional as well: with no manifest at all, Claude Code would still discover the components by directory convention.

**Comment 2, on the missing version.** Please add one. Treating the plugin like any other dependency and versioning it is what lets updates and version tracking work across the team.

```json
{
  "name": "svg-splitter-review",
  "version": "0.1.0",
  "description": "Reviews the SVG Splitter repo",
  "author": {
    "name": "Lewis Menelaws"
  }
}
```

**Comment 3, on the name.** Confirm that this is the prefix we want to type. The `name` value namespaces skills in the form `/plugin-name:skill-name`, so ours will run as `/svg-splitter-review:<skill-name>`. The prefix keeps our skills from colliding with anyone else's.

**Comment 4, on the folder layout.** Approved. Packaging needs no rewriting, and the change simply copied the pieces into the plugin's own folder: skills at `skills/<skill-name>/SKILL.md`, agents at `agents/<agent-name>.md`, hooks at `hooks/hooks.json` and MCP server configs at `.mcp.json`. These are the conventional locations where Claude Code looks for components.